Priya maintains a .NET service, and her package restore fails on every secure download once she runs it sandboxed on Windows. A PowerShell web request fails the same way.

The cause is Schannel, the operating system's TLS stack. Anthropic Sandbox Runtime (srt), in alpha on Windows, runs commands under a write-restricted token, and Windows does not hand TLS credentials to a restricted token. A client that uses Schannel cannot complete an HTTPS handshake. The affected tools are:

- `System32\curl.exe`
- PowerShell `Invoke-WebRequest` and `Invoke-RestMethod`
- .NET `HttpClient`, and with it `dotnet restore` and NuGet
- `winget`
- anything else built on WinHTTP, WinINet or Schannel, including git with `http.sslBackend=schannel` and cargo, whose bundled libcurl uses Schannel on Windows

No workaround exists inside the sandbox. Priya has to run `dotnet restore` outside it.